Voila API, a plugin in the Claude plugin marketplace, equips Claude with knowledge of three areas, according to its listing: Voila's REST API schemas, its shipment workflows and its courier management capabilities. The listing says this knowledge covers shipment creation, real-time tracking, manifesting, collections, webhooks and pricing. Voila is the API made by The Despatch Company.